**`requiredMaximumVersion` and local sessions in Claude Desktop**

`requiredMaximumVersion` is the setting an organization uses to limit the Claude Code version. Claude Desktop runs local **Code** tab sessions on its own copy of Claude Code, and when that copy is newer than the limit, those sessions fail. The error's details say Claude Code is "newer than the maximum version allowed by your organization". An administrator resolves it by removing the limit or raising it to at least the Claude Code version shown in the message.